Cache diagnostics keeps a narrow record of each Claude Messages API request that opts in. The record, called a fingerprint, has two kinds of content only: cryptographic hashes and estimates of token counts. With these the API can detect where a later request diverged from the earlier one. Anthropic stores no raw prompt text and no raw text of Claude's outputs for this feature, and the fingerprints serve the comparison alone, with no other use made of them.